**When a Claude API application needs the exact time**

Knowing today's date is not the same as knowing the time right now. Claude Academy's "Building with the Claude API" course lists this as a limitation of Claude, which may have the date while lacking the exact time. For an application where precision matters, such as one that schedules reminders, the fix is a custom tool (a developer-built capability Claude can call) that returns both the present date and the present time. In the course's reminder project, that tool is called "get the current date time."